A sales-call rehearsal tool stores each practice session so the rep can resume tomorrow. Some sessions reload at full length even though logs show a summary was requested near the end. The Python script exited its loop and saved before that summary came back.

With background compaction on the Claude API (beta, `compact-2026-09-04` header, select models), the compaction request runs beside the conversation, so it can still be pending when the last turn finishes. The program should wait for it and swap before saving or continuing:

```python
if pending is not None:
    swap_in(history, pending.result(), sent)
executor.shutdown()
```

`pending.result()` waits for the compaction response. `swap_in` replaces the first `sent` messages with the returned block if `stop_reason` is `"compaction"`, and otherwise leaves the history alone. The thread pool is shut down afterward, and the saved session includes the summary.